On Microsoft Foundry, a Claude application learns that it went over its rate limit from a `429 Too Many Requests` error. A dashboard built to plot header values such as `anthropic-ratelimit-input-tokens-remaining` or `anthropic-ratelimit-output-tokens-reset` would have nothing to read there, and Azure's monitoring tools fill that role. What Foundry omits are Anthropic's standard rate limit headers: the `-limit`, `-remaining` and `-reset` variants of `anthropic-ratelimit-tokens`, `anthropic-ratelimit-input-tokens` and `anthropic-ratelimit-output-tokens`.